The C# SDK tool runner, a beta helper that executes Claude's tool calls on the Claude API, does not currently support modifying tool results before they are appended to the conversation. It constructs each `tool_result` block internally and offers no hook for altering it. Adding `cache_control`, the metadata that enables prompt caching on a tool result, is one example of an edit that this rules out.